# Glossary: five terms for keeping Claude's earlier reasoning valid

These entries apply to Claude API models with preserved thinking: Claude Fable 5.2, Claude Mythos 5.2, Claude Fable 5.1, Claude Mythos 5.1, Opus 5.5+, Sonnet 5.5+ and Claude Haiku 5.5. On them, the `signature` of a `thinking` block records the conversation that came before it, and changing that conversation either drops the later reasoning or fails the request.

**Wire bytes.** The `messages` array exactly as the application sent it, plus the assistant content exactly as it arrived. An application stores these and replays them. It does not regenerate history from its own domain model.

**Ingestion.** The moment a tool result, document or image enters the conversation, before any request has carried it. Truncating, downscaling and token counting belong here and nowhere later. Shrinking history afterwards is left to server-side context editing (tool-result clearing, thinking clearing) or server-side compaction, neither of which counts as an edit.

**`file_id`.** A Files API reference, useful for content whose bytes could otherwise differ from one turn to the next, such as a URL fetched again or an upload encoded again. An image costs the same tokens when it is sent by reference.

**Turn-scoped system message.** A `role: "system"` message with `"clear_at": "next_user_message"`, available with beta `mid-conversation-system-clear-at-2026-08-21`. Its content is `text` only. It accepts no `cache_control` marker, so the cache breakpoint belongs on the preceding user turn. The next user message clears it, including one made up entirely of `tool_result` blocks.

**Cleared message.** A turn-scoped system message whose turn has passed. It renders nothing and adds no input tokens, but later thinking is still checked against it. Removing it saves nothing and counts as an edit, so every copy stays byte for byte where it was sent.